A search snippet often shows that an article or specification is on topic without containing the answer itself. Downloading every result would address that, but it is avoidable: Claude can judge relevance from the snippets, pick two or three URLs, and pull just those pages whole, which also gives it exact passages to cite. Claude Platform supports this by combining the web search tool with the web fetch tool, a pairing known as cite-then-fetch.